A university student juggles lectures, assignment due dates, a part-time job, workouts and weekends with friends. He already talks to Claude and would like the week laid out there.

Goony is a plugin built for this kind of planning. According to its listing in the Claude Marketplace, it "Plans your whole week (classes, deadlines, gym, shifts, plans with friends) right from your chat with Claude." The planning happens inside the conversation. The marketplace listed Goony under "Trending now," a group it describes as "Fast-growing plugins this week," so that placement reflects a particular week. To use it, he would look for Goony among the plugins at claude.com/marketplace.